Per-message effort is the Claude Platform tool for adjusting adaptive thinking in the middle of a cached conversation. Adaptive thinking means that Claude determines on each request whether to think and for how long, and effort is the level that changes how often and how deeply it does so. Use the per-message form when the appropriate depth of thinking is different at a later point in the cached conversation than it was earlier.